**If we enable the built-in browser in Claude Desktop on third-party (3P), do admins lose any say over where Claude goes on the web?**

No. Admins can choose which sites Claude may open in the built-in browser, as Anthropic's Claude changelog stated on Sep 17, 2026. They also decide whether the browser is available at all, because it is off by default and is something admins turn on for Cowork and Code sessions. The person using the app has an approval step too: after that person approves a site, they can work with Claude on its pages. All of this applies to Claude Desktop on third-party (3P), where model inference goes through a provider the organization configures.